**Q: Do I need a particular plan for Claude's weather and recipe cards? My coworker gets them and I don't.**

Your plan is not the cause, since visual responses and interactive content are available to all Claude users. Check web search first. The weather and recipe displays, called data display widgets because they show real-world data, require web search to be enabled.

Next, check your connection. Data display content needs an active internet connection, and connectivity problems can affect it. The device also counts: these widgets render in Claude on web and desktop, while Claude for iOS and Android gives the same information as text only.